**A boxed response for reading on screen**

For a Claude API response framed in a box and meant for human eyes, the `ant` CLI offers the `pretty` format. The box has a cost: that output is no longer JSON. When indented JSON is needed instead, choose `json` or `auto`. All three are values of `--format`, whose remaining options are `jsonl`, `yaml`, `raw` and `explore`.

```bash
ant beta:agents list --format pretty   # boxed, not JSON
ant beta:agents list --format json     # indented JSON
```

Agents are a beta resource, hence the `beta:` prefix.